AI Fluency for Scientists is a course on Claude Academy, currently marked as beta. It is a structured program that teaches scientists how to approach their work in an AI-fluent way. The course contains 40 lessons, and its total length is about 3 hours. Finishing it does not earn a completion badge.